**Finding a Workspace's review and storage settings in the Claude API**

Human review, safeguards storage and transcripts storage each have an entry in a retrieved Workspace, and each entry reports its setting through a `type` field. In the example response, `human_review.type` is `"disabled"`, `safeguards_storage.type` is `"internal"`, and `transcripts_storage.type` is also `"internal"`. All three entries are nested under one top-level field, `inference_data_privacy`, in the Workspace object that the Claude API's beta Get Workspace endpoint returns.